Diego dropped `${user_config.api_endpoint}` into a hook's command string in his Claude Code plugin. The same reference had worked in his MCP server's `env`, yet the hook now fails with an error and never runs.

The behavior is deliberate. `${user_config.KEY}` is how a plugin refers to a value the user saved through `userConfig`, but three fields reject it: shell-form hook commands, monitor commands, and an MCP server's `headersHelper`. Each of these fields is handed to a shell, and the shell would re-parse whatever text was substituted in. A component that uses `${user_config.*}` in one of them fails with an error instead of running.

For his hook, Diego can switch to exec form with `args`, or read `CLAUDE_PLUGIN_OPTION_API_ENDPOINT` from the hook's environment. Monitors and `headersHelper` get no option values from Claude Code, so those scripts must obtain the value themselves.